A company's only in-house lawyer rushed through setup and left some answers blank. Now new policy shortfalls are arriving, and she wants to know what happens when nobody is named to handle them.

The gap-surfacer skill in the regulatory-legal plugin of Anthropic's claude-for-legal repository gives Claude three fallbacks for empty or `[PLACEHOLDER]` values:

- **No triager** in `## Gap response process`: assignment stays open, and the output says so.
- **No owner** in the policy library for the affected policy: the gap is logged as `owner: [unassigned]`, and she is told to fill in the library's Owner column.
- **No escalation path**: an overdue material gap is still reported as overdue, with a note that no path is set.

For a missing triager or escalation path, the note offers two fixes. She can edit `~/.claude/plugins/config/claude-for-legal/regulatory-legal/CLAUDE.md` or run:

```
/regulatory-legal:cold-start-interview --redo
```